`null` clears `system` or `description` in a Claude Managed Agents (beta) agent update. Each SDK spells it differently: `None` in Python, `nil` in Ruby, `Optional.empty()` in Java, `param.Null[string]()` in Go and `Nullable::Null` in Rust. It can't clear `name` or `model`, since every agent needs both. When given a new value, any of these four fields is replaced with it. Clearing a description in Python:

```python
client.beta.agents.update(agent.id, version=agent.version, description=None)
```